For a capacity plan, Jonas wants four client sessions hitting his HTTP MCP server with five calls in flight and 25 calls per second each. He is unsure whether to enter the per-session numbers or the sums.

The MCP Inspector CLI takes the sums. With `--load-connections`, which opens several independent connections over HTTP or SSE, `--load-concurrency` (calls in flight) and `--load-rate` (calls started per second) are totals across all connections. The workers that make the calls are split among the connections as evenly as the counts allow:

```bash
mcp-inspector --cli https://example.com/mcp --method tools/call --tool-name search \
  --tool-arg query=mcp --load --load-duration 30 \
  --load-connections 4 --load-concurrency 20 --load-rate 100
```

Here 20 workers are divided over four connections, five apiece, and 100 calls per second is the rate for the whole run. Because of this split, `--load-connections` can't exceed `--load-concurrency`, so a run with 50 connections needs a concurrency of at least 50.